**Q: Which API version does `@anthropic-ai/sdk` talk to, and can one call use a different one?**

The Anthropic TypeScript SDK sends the `anthropic-version` header on its own, set to the API version that belongs to the SDK's major version. You can replace it for a single call by passing `headers` in the second argument:

```typescript
const message = await client.messages.create(
  {
    max_tokens: 1024,
    messages: [{ role: "user", content: "Hello, Claude" }],
    model: "claude-opus-5-6"
  },
  { headers: { "anthropic-version": "My-Custom-Value" } }
);
```

Here `My-Custom-Value` is a placeholder. The override carries a risk: it might result in incorrect types and other unexpected or undefined behavior in the SDK. Leave the default in place unless you need a different value.